**Q: Choosing a Claude model for the helper agents in my system**

My orchestrator hands out lots of small jobs: label this message, pull fields from that invoice, decide which queue a request belongs in. Every call has to come back fast. Does Anthropic make a model aimed at that?

**A:** Claude Haiku 5.5 is the one designed for it. Anthropic released it on October 7, 2026, and built it for work that arrives in high volume and is sensitive to latency. The named use cases match your list: classification (labeling the message), extraction (the invoice fields), and routing (picking the queue). Subagent tasks, where a helper model carries out a piece of work for a larger agent, are also among its intended uses. On the Claude API, request it as `claude-haiku-5-5`.